### Reading the two "Invalid ... format" file messages

**Q:** Our logs from the Claude Compliance API show `Invalid claude_gen_file_id format` on some lines and `Invalid claude_file_id format` on others. We didn't log URLs. What can I work out from these?

**A:** The wording tells you which endpoint family answered. Both are 400 `invalid_request_error` responses meaning that the ID in the path isn't in an accepted form:

```text
Invalid claude_gen_file_id format: 'claude_chat_01H5CWunD7RpVJ5bHa8RCkja'
Invalid claude_file_id format: 'claude_gen_file_01TbR8wAcCeFhJkLnPqStUvX'
```

The first comes from `/v1/compliance/apps/chats/generated-files/*` and the second from `/v1/compliance/apps/chats/files/*`. The quoted value is the rejected ID. Above, a chat ID went to a generated-file endpoint, and a `claude_gen_file_...` ID went to a file endpoint. If the ID did go to the right endpoint, it was truncated or altered; copy it again from the response that returned it.